**Finding out what happened in a finished Zoom meeting**

Someone who wants to search what was said in Zoom meetings, pull up the assets attached to a meeting, or fetch recording-oriented resources after a meeting is directed to the Zoom MCP server. This guidance comes from `transcript-retrieval.md`, an example in the zoom-mcp skill of the partner-built Zoom plugin. The plugin lives under `partner-built/zoom-plugin` in the anthropics/knowledge-work-plugins GitHub repository and helps Claude plan, build, and debug Zoom integrations.